**Q: I assumed `linkedToMasterDate` was the day a Schwab account was opened. It's the only date I see in the account-owners results. Am I reading it correctly?**

No. `linkedToMasterDate` is the date the account was linked to the firm's master account, not the date it was opened. According to the Schwab read rules in Anthropic's Claude for Financial Advisors plugin, the date opened is the account's `establishedDate`, which `schwab-as-list-accounts` and `schwab-as-list-profiles` return.

You see only the one date because `schwab-as-list-account-owners` returns `linkedToMasterDate` alone. For that reason the rules tell Claude to read the date opened from `schwab-as-list-accounts`, even when the household's accounts were found through the owners tool.